A founder who handles his startup's sales alone has heard that Anthropic publishes an add-on that turns Claude into a sales specialist. He has a terminal open and wants to know what to type.

What he is after is the Sales plugin, which lives in Anthropic's GitHub repository anthropics/knowledge-work-plugins. Installing it takes two commands, run in this order:

```bash
claude plugin marketplace add anthropics/knowledge-work-plugins
claude plugin install sales@knowledge-work-plugins
```

The first command adds the repository as a plugin marketplace. The second installs the plugin named `sales` from that marketplace, which is why it is written as `sales@knowledge-work-plugins`. The Sales plugin is primarily designed for Cowork, Anthropic's agentic desktop application, though it also works in Claude Code, and it helps with call prep, follow-up, account research, deals, pipeline and forecasting.